**I'm a developer on our team. Can I accept the Platform Zero Data Retention terms myself, or does someone else have to?**

It takes an admin, specifically an admin of the organization that creates your user profiles. That person accepts the terms under **Programs** in the Verification Portal. If the organization is on the Claude API, the admin signs in at https://portal.anthropic.com/programs/platform-terms and selects the organization. If you use Amazon Bedrock, the admin starts in AWS instead.

Tell your admin to hold off until your team has reviewed how to separate eligible traffic, because accepting too early can give zero data retention to end customers who aren't eligible.